**`block.type == "text"` for extracting the reply**

`block.type == "text"` is the filter that picks Claude's written answer out of a Messages API response in Python when threshold compaction (beta, header `compact-2026-01-12`) is enabled. With that feature, `response.content` can also hold a `compaction` block, which carries a summary of older context. Wrapped in `next()` with `""` as the default, the filter yields the text of the first text block, or an empty string when the response has none.

```python
reply = next((block.text for block in response.content if block.type == "text"), "")
```